Does the team's committed configuration still count when the work isn't happening on anyone's laptop? Aisha, who runs platform engineering for an online bookshop, asks this before letting her developers hand tasks to Claude Code in the cloud. She had been drafting a second set of instructions just for those runs.

For the case she has in mind, the existing file is already read. Claude Code cloud sessions outside a project's threads read a repository's committed `.claude/settings.json` too. The reason is where the session begins: a cloud session with one repository starts inside the clone, so the committed file applies there as well.

Aisha keeps a single file at `.claude/settings.json` at the top of the repository and commits it. She notes the two conditions for her team: the cloud session is outside a project's threads, and it has one repository.